Rebooting is Lena's first reflex whenever the agent server behind her theater's box-office assistant misbehaves. Today the nightly review of sessions looks broken, and her hand is already on the restart command.

For risk detection problems on a self-hosted Managed Agents server, the order is the reverse: search the server log, then restart. The command depends on the deployment. On Docker Compose:

```bash
docker compose logs migrate cma-server
```

On Kubernetes:

```bash
kubectl -n cma-server logs -l anthropic.com/role=server --tail=-1 --prefix
```

Lena can search the output for text that matches her symptom, such as `call failed` for a check that keeps failing, `waits for an open run` for one that never finishes, or `the database has not applied` when risk detection is absent from the console. A check also fails if the server shuts down while it runs.